A man who sells handmade candles online wonders whether connecting his shop adds anything beyond the star ratings he already reads. In the review-reputation skill of Anthropic's Small Business plugin, each kind of backbone source contributes something different. A CRM supplies tickets and feedback. A payments connector supplies disputes and refunds. A storefront supplies order history, meaning who bought what and when, along with fulfillment and refund patterns. For his Shopify store, the skill looks at orders, fulfillment times and refunds and reads them as behavior rather than opinion: they record what customers did, where a review records what they said. The details of that Shopify analysis are covered in the skill's `churn-signals.md` file.